When a coding agent on Claude Platform on AWS should answer the user while its test suite is still going, it needs a model that accepts a `tool_result` block with `status: "running"`. Eleven qualify there. The Opus choices are Claude Opus 4.8, 5, 5.5 and 5.6, and the Sonnet choices are Claude Sonnet 5, 5.5 and 5.6. Claude Fable 5, 5.1 and 5.2 and Claude Haiku 5.5 complete the platform's list for async tools on the Messages API.